**Coloring text in a Claude Code status line**

To tint part of the Claude Code status line (the bar at the bottom that displays your script's output), print a color code before the text and a reset code after it. In the multi-line example, red is `\033[31m`, green `\033[32m`, yellow `\033[33m`, cyan `\033[36m`, and the reset is `\033[0m`. These are ANSI escape codes for terminal colors. Bash emits them through `echo -e`, while Node.js spells the prefix `\x1b` in place of `\033`:

```javascript
const CYAN = '\x1b[36m', GREEN = '\x1b[32m', YELLOW = '\x1b[33m', RED = '\x1b[31m', RESET = '\x1b[0m';
console.log(`${CYAN}[${model}]${RESET} 📁 ${dir}${branch}`);
```